**Q: Our Claude Code traffic goes through an LLM gateway and we set `CLAUDE_CODE_DISABLE_EXPERIMENTAL_BETAS`. I assumed that rules out auto mode's server-side check. Right?**

Not since Claude Code 2.1.319 (November 6, 2026). That release changed auto mode behind an LLM gateway so that `CLAUDE_CODE_AUTO_MODE_SERVER=1` turns on the server-side check even while `CLAUDE_CODE_DISABLE_EXPERIMENTAL_BETAS` is set:

```bash
export CLAUDE_CODE_AUTO_MODE_SERVER=1
```

One condition matters for administrators. If `CLAUDE_CODE_DISABLE_EXPERIMENTAL_BETAS` comes from managed settings, those managed settings must set `CLAUDE_CODE_AUTO_MODE_SERVER=1` too. So first check where the betas variable is defined. When it is in managed settings, whoever maintains them needs to add the `1` there.